**I've got a formatting script bundled in my Claude Code plugin. How do I run it each time Claude changes a file, and must it live in `scripts/`?**

Use a hook, which runs something automatically at a point in Claude Code's lifecycle. Put this in `hooks/hooks.json` at the plugin root to run the script after Claude writes or edits a file:

```json
{
  "hooks": {
    "PostToolUse": [
      {
        "matcher": "Write|Edit",
        "hooks": [
          {
            "type": "command",
            "command": "\"${CLAUDE_PLUGIN_ROOT}/scripts/format.sh\""
          }
        ]
      }
    ]
  }
}
```

The folder name is up to you. The hook locates the script through the path `${CLAUDE_PLUGIN_ROOT}/scripts/format.sh`, so `scripts/` is merely a convention. If you choose another name, change the path in `command` to match it.